`"audience": "https://api.anthropic.com"` is the audience condition in a Workload Identity Federation rule for Idira Secure Workload Access (SWA). It requires the workload's JWT-SVID, the short-lived JWT that carries its SPIFFE ID, to be issued for Anthropic. Deleting the line doesn't remove the condition, because a rule with no `audience` still checks for `https://api.anthropic.com`. When requesting the JWT-SVID, ask for this audience alone. A token that also lists another service's audience could be presented to Anthropic by that service.